Dana is automating team onboarding for her company's Claude Console organization. Her Python script already sends invites and creates a workspace, and she wants the final step to mint a fresh key for the new team. She can't find a call for it.

The Admin API has none. It can list, rename, deactivate, and archive API keys, but it can't create them. New API keys come only from the Claude Console, so that step stays outside her script.

The key endpoints suit a scheduled audit rather than provisioning. With `anthropic>=1.1.0` and an admin credential, Dana can run a recurring job that reviews what exists:

```python
for key in client.beta.organization.api_keys.list(status="active", limit=1000):
    print(key.name, key.expires_at)
```

If the audit leads her to retire a key, deactivating it is reversible and archiving it is not.